**grant-rfp-writer on program officer relationships**

Anthropic's Small Business plugin contains a skill called grant-rfp-writer, whose drafting reference takes a position on how nonprofits deal with funders. It calls a program officer relationship "a real asset for a nonprofit" and says that correspondence reading as boilerplate wastes that asset. The skill makes this point alongside its rule that letters to a program officer draw on the shared voice profile, so they sound like the organization.